An organization on Claude Platform can have up to 1,000 workspaces by default. Because the workspace is what isolates custom Skills (Agent Skills you upload), a multitenant product that assigns one workspace to each tenant is bounded by that number. The figure is a default, and your account team is the contact if tenant isolation calls for more workspaces.